A user who names the slide titles, asks for a chart on one slide and a table on another, and lists particular competitors, years and data points should find all of that in the finished deck, with titles word for word and values and formats exactly as given. Claude is instructed to verify this before finishing. These checks are labeled prompt fidelity in the quality checklist of the competitive-analysis skill, which belongs to the Market Researcher agent plugin in the anthropics/financial-services GitHub repository.